Every Friday, a university media technician named Priyanka copies the week's recorded lectures from Zoom's cloud to a department drive. She automated the job, but her script fails at the step that fetches the file.

The partner-built Zoom plugin for Claude, kept in anthropics/knowledge-work-plugins, covers this in its `build-zoom-rest-api-app` skill, a reference for server-side work with the Zoom REST API. Under "Recording download fails," the skill names two requirements: Bearer authentication and following redirects.

That gives Priyanka two checks. Her download request must authenticate with a Bearer token, and her HTTP client must follow redirects instead of stopping at the first response. The skill points to its Recording Pipeline example, `examples/recording-pipeline.md`, which covers webhook-triggered downloads. File types and download authentication are described in `references/recordings.md`.